**`PaymentRequiredError` and streamed linked billing replies**

`PaymentRequiredError` is the Anthropic SDK's class for HTTP `402` (`PaymentRequiredException` in Java and PHP, `AnthropicPaymentRequiredException` in C#). It doesn't catch every billing failure in Claude Platform OAuth linked billing (beta). When `linked_organization_billing_unavailable` cuts a streamed reply, the HTTP status is already `200`, so the class doesn't apply. On `/v1/messages`, the Claude API delivers the failure as an `error` event in the stream. Check that event for these values:

* `error.type`: `billing_error`
* `error.details.error_code`: `linked_organization_billing_unavailable`